# Prompt audit: the line "Do not think, just answer"

A scheduling agent runs on Claude Opus 5 through the Claude API with `"thinking": {"type": "disabled"}`. Its system prompt ends with "Do not think, just answer." Users report replies that contain `<thinking>` tags and what looks like a calendar tool call printed as plain text.

**What the audit found.** With thinking off, Claude Opus 5 can put `<thinking>` and other internal XML tags in its text, and it can write tool calls there too. The printed calendar call had no effect, because a tool call in text is never executed. It also remained in the history that subsequent turns were built on. The closing prompt line made matters worse: an instruction not to think raises the likelihood of these tags.

**Preferred change.** Switch to adaptive thinking and control the amount with a lower effort level, the setting in `output_config.effort`:

```json
{
  "model": "claude-opus-5",
  "thinking": {"type": "adaptive"},
  "output_config": {"effort": "low"}
}
```

Omitting `thinking` altogether also selects adaptive thinking.

**Fallback change.** Where thinking has to stay off, delete the line from the prompt. The same edit is needed for any prompt used with Claude Sonnet 5.5 under `"between_tools"`, that model's way of turning thinking off.

**A related check.** The team also has an endpoint on Claude Haiku 5.5 that returns JSON and uses their own tools. With thinking off, Claude Haiku 5.5 can leave out a tool call that it needs, so that endpoint should run with adaptive thinking as well.